Settings carried over unchanged from a higher Claude tier can fail or mislead on a cheaper one. The cheaper model may refuse the `thinking` configuration in the existing request, and a fixed effort level may not match its default or fall within its range, since both differ between models. The remedy is to verify what the new tier accepts, start at its default effort and test lower levels from that point. Where the tier has no `effort` support, one evaluation at its default is the whole test. These checks complete each tier drop in the stepping-down method.